**How a cached Claude prompt prefix expires**

No manual way exists to clear a cached prompt prefix on the Claude API. A prefix goes away automatically once it has been inactive for at least 5 minutes, and every request that uses it renews its lifetime. If requests arrive too far apart for that window, a 1-hour option is available. Prompt caching calls this minimum lifetime the cache TTL, and 5 minutes is its default.